# Decision guide: overriding git settings in self-hosted runner hooks

On Claude Code v2.1.280 or later, a self-hosted runner (self-hosted environments are in public beta on Team and Enterprise plans) fixes certain git settings for its `checkout` and `post-session` hooks. Editing `~/.gitconfig` or `.git/config` won't change those settings. Three routes will, and the right one depends on the setting.

| Goal | Route |
| :- | :- |
| Replace a configuration key for both hooks | Export a `GIT_CONFIG_KEY_n`/`GIT_CONFIG_VALUE_n` pair in the runner's environment |
| Change a key for one git command | Pass `git -c` inside the hook |
| Change protocols, the SSH command or the credential prompt | Set `GIT_ALLOW_PROTOCOL`, `GIT_SSH_COMMAND` or `GIT_ASKPASS` in the runner's environment |

**Configuration pairs.** Your pair replaces the runner's value for the same key. Numbering starts at `0`, and `GIT_CONFIG_COUNT` must state how many pairs there are. This example enables a git hooks directory, since `core.hooksPath` is otherwise `/dev/null` and repository hooks are skipped:

```bash
export GIT_CONFIG_COUNT=1
export GIT_CONFIG_KEY_0=core.hooksPath
export GIT_CONFIG_VALUE_0=/etc/claude/git-hooks
```

If the count announces a last pair that doesn't exist, all of your pairs are discarded and a `[runner:warn]` line appears at startup. The system git configuration can also supply `core.hooksPath`, provided the runner's user can't write the file, the named directory or its hook files; otherwise a startup `[runner:warn]` line explains why the value was ignored.

**`git -c`.** This wins over any pair, yours or the runner's, but it can't alter the three environment variables in the table, which git reads before configuration.

**Environment variables.** The runner passes all three through as you set them. They are the way to customize SSH and prompts, because `core.sshCommand` and `core.askPass` in configuration files are ignored. `GIT_SSH_COMMAND` and `GIT_ASKPASS` also reach the session's git through inheritance, so never embed a credential in either.